**Claude Desktop can't locate a tunnel helper program**

Dmitri, a robotics developer on a Mac, keeps a small tunnel tool in a folder of his own. His SSH config calls it by its short name in a `ProxyCommand`, the command that `ssh` runs to reach the host. His terminal finds the tool, while Claude Desktop reports `Proxy program not found`.

On macOS and Linux, this error and its other wording, `Install <host>’s proxy program, or fix its path`, have two fixes. The first is to give the program's full path in the `ProxyCommand`:

```text
Host robot-lab
  ProxyCommand /Users/dmitri/tools/labtunnel
```

The second is to export a `PATH` that includes the program's folder:

```bash
export PATH="/Users/dmitri/tools:$PATH"
```

If Dmitri chooses the export, he can put it in a shell startup file such as `~/.zshrc`, then quit and reopen Claude Desktop.